**Where are the token counts in a Claude Messages API response? I'm logging them from bash.**

They sit in the `usage` object of the JSON response, as `usage.input_tokens` and `usage.output_tokens`. Save the response from cURL, then read each field with `jq`:

```bash
response=$(curl -s https://api.anthropic.com/v1/messages \
  -H "Content-Type: application/json" \
  -H "x-api-key: $ANTHROPIC_API_KEY" \
  -H "anthropic-version: 2026-10-21" \
  -d '{"model":"claude-opus-5-6","max_tokens":16000,"messages":[{"role":"user","content":"Hello"}]}')

input_tokens=$(echo "$response" | jq -r '.usage.input_tokens')
output_tokens=$(echo "$response" | jq -r '.usage.output_tokens')
```

After those lines run, the shell variables `input_tokens` and `output_tokens` hold the two counts, ready for your log. Stick with `jq` for this, since `grep` and `sed` break on quotes, escapes and multi-line content in JSON.